**Q: How am I supposed to learn that my key policy is wrong on Claude Platform on AWS if nothing tests it up front?**

You find out when you attach the key. Claude Platform on AWS has no **Verify** step for customer-managed encryption keys (CMEK), so a problem with the key shows at the moment of attaching it to a workspace.

One cause of a failed attach is a key policy mismatch. Print the AWS KMS key policy:

```bash
aws kms get-key-policy \
  --region <REGION> \
  --key-id <KEY_ARN> \
  --policy-name default
```

Then compare the output with the policy on the setup page, fix any difference, and click **Save** again.